**Aren't "objects are landing in the bucket" and "Anthropic's check passes" the same thing for customer-owned storage on the Claude API?**

They're different, and either one can be true without the other.

Writes can succeed while the daily check fails. A changed setting, such as an added lifecycle rule, fails the check too, so look for one when `status.healthy` (returned when you get the bucket through the Admin API) is `false` despite working writes.

The check can also pass while some writes fail. If only the IAM roles for Transcripts and Safety Cases fail, `status.healthy` might not change, and you might miss both `external_storage.failed` and `external_storage.recovered` from the organization webhooks beta. Cover that gap yourself by watching for Transcripts and Safety Cases objects in the bucket.